An astronomy club's observation-log summarizer keeps a small lookup table that maps each environment to a model name. Volunteers test against the Claude API, one chapter runs the Google managed version of Claude Models on Google Cloud, and another runs the Anthropic managed version. The maintainer is adding Claude Sonnet 5.6 and expects to track down three different names.

All three rows take the same ID:

| Platform | ID |
| --- | --- |
| Claude API | `claude-sonnet-5-6` |
| Claude Models on Google Cloud (Anthropic managed) | `claude-sonnet-5-6` |
| Claude Models on Google Cloud (Google managed) | `claude-sonnet-5-6` |

Who manages the Google Cloud offering makes no difference to the model name, and the ID is fixed, with no date suffix or alias. The table would need a different value if a chapter adopted Amazon Bedrock's `bedrock-runtime` endpoint, where the ID is `global.anthropic.claude-sonnet-5-6`.